**Setting up the IAM OIDC provider so AWS accepts Claude's token**

For AWS to accept the identity token that Claude Tag presents through federated agent access, the IAM OIDC identity provider needs the full issuer URL and the right audience. Dropping the `/agents` path from `https://identity.anthropic.com/agents` breaks the match, and so does an audience list that lacks `sts.amazonaws.com`. Seeing the URL displayed without `https://` is normal, since AWS omits that prefix. These two provider settings are what to verify when CloudTrail logs the role's `AssumeRoleWithWebIdentity` event with the code `InvalidIdentityToken`.